Record-only mode is the preserved-thinking behavior in which `prefix_mismatch_behavior` is left unset and a failed prefix check (an edit before a replayed thinking block) is listed as `thinking_mismatch_allowed`. Claude Fable 5.2 and Claude Mythos 5.2 don't offer it. Both enforce the check for all accounts, so the Claude API rejects an edited history with a 400 unless the request sets `"drop_block"`. Claude Fable 5.1 is looser: a 400 there is possible, though not certain.